An event planning workspace is one use of projects in the Claude apps. A project is a self-contained workspace whose uploaded documents are available to Claude in each of its chats. An organizer uploads venue contracts, speaker bios and attendee data to the project. From those files Claude can help generate run-of-show documents, attendee communications and post-event reports, all consistent with the theme of the event.